Design Playground and Data Explorer are two of the six built-in templates in Playground, a Claude marketplace plugin that generates interactive single-file HTML explorers. Design Playground is meant for exploring visual components such as buttons, cards and typography. Data Explorer serves a different job: constructing SQL queries, API calls and regex patterns.